`otelHeadersHelper`, the Claude Code setting that generates headers for OpenTelemetry exports over `http/protobuf` or `http/json`, can go in any settings file: user, project, local, or managed. It is unset by default. Its value is a string, either an executable path or a shell command line. The environment variable `CLAUDE_CODE_OTEL_HEADERS_HELPER_DEBOUNCE_MS` sets its refresh interval.

```json
{
  "otelHeadersHelper": "/bin/generate_otel_headers.sh"
}
```